**Q: If `MFG_LABOR_RATE` is set and our plant profile holds a different labor rate, Claude for Manufacturing shows both on the internal cost sheet so I can spot the mismatch, right?**

No. When an `MFG_*` environment variable is set, the plugin tells its skills to check it by name, without printing it. Any value that the profile also holds for that rate is not used and not printed anywhere, the internal cost sheet included, whether as a comparison or as a conflict note. The skill only mentions by name that one exists, with wording such as "labor rate from `MFG_LABOR_RATE`; the plant profile also holds one".

The plugin's stated reason is that two numbers for one rate on the same sheet invite someone to pick the other.